Priya manages IT at a logistics firm that used the earlier Claude in Slack app. Her help desk queue holds four tickets about `@Claude` not answering, and each describes a different symptom. All four channels are still on the Legacy version, and Claude Tag doesn't answer mentions where Legacy is in effect. A mention gets the first outcome that applies, in this order:

1. In a Slack Connect channel, which is shared with another company, there is no reply.
2. In a channel shared across workspaces in an Enterprise Grid, Claude posts a notice that it can't respond there.
3. In a channel that includes a guest, Claude posts the guest notice, unless the channel's guest setting is **Full access**.
4. Any other channel gets the retirement notice.

To move each channel off Legacy, Priya sets **Claude Tag version** to **New** on that channel's **Advanced** tab under **Claude's access > Channels**.